An IT administrator at a regional bank already holds an Admin API key for his company's Claude API organization. He plans to use it in a script that manages the organization's token issuers and wants to check that it will work. It will not. The Federation Issuers endpoints of the Claude API, under `/v1/organizations/federation_issuers`, do not accept Admin API keys. What they require is an OAuth access token that carries the `org:admin` scope.

The rule has no exception among the five operations. Creating, listing, getting, updating and archiving a federation issuer all need that token, including the two read-only `GET` calls. He should obtain the token from `ant auth login --scope org:admin` or from a workload identity federation (WIF) rule, and have his script use it in place of the Admin API key.